The Java SDK and the Go SDK are official Anthropic SDKs for the Claude API, and both were released in alpha on December 17, 2024. The Java SDK moved to beta on January 31, 2025 and to its first stable release on March 31, 2025. The Go SDK reached its first stable release on May 22, 2025.